**We have a C# app and a Go worker, both behind a token-checking gateway to Claude. Which of the two secrets stays as the SDK credential after upgrading?**

The gateway token stays, and the API key moves into a plain header. In the Anthropic C# SDK v13, keep `AuthToken` and add `X-Api-Key` through `ExtraHeaders`. In the Go SDK v2, keep `option.WithAuthToken` and add the key with `option.WithHeader`:

```go
client := anthropic.NewClient(
	option.WithAuthToken(gatewayToken),
	option.WithHeader("X-Api-Key", apiKey),
)
```

A client in these versions holds one credential, so don't also set `ApiKey` or `option.WithAPIKey`. For both languages the gateway has a job as well: it must drop its `Authorization` header before forwarding, because the Claude API expects one credential on each request.